**What exactly counts as "Legacy ZDR"? I can't tell if the label describes us, and we want to try Claude Opus 5.6.**

Legacy ZDR is defined by exclusion: it is any zero data retention (ZDR) arrangement other than Enterprise Frontier Safeguards ZDR. If your organization has ZDR and it isn't the Enterprise Frontier Safeguards kind, the label applies to you.

It matters because Claude Opus 5.6 requires 30-day data retention unless your organization is eligible to use it with ZDR. Not every Legacy ZDR organization is eligible, and some need approval or must accept terms first. Check whether you can use the model under Legacy ZDR before you move traffic. On the Claude API, a request that doesn't meet the requirement returns a 400 error.